A newly created Claude Code rule that stays silent can be examined at four points: its location, its written pattern, how that pattern behaves in a test, and its enabled flag. The file should sit in the project's `.claude/` directory and not the plugin's. Opening it with the Read tool confirms the pattern is correct, and a Python one-liner with `re.search` tests it. The frontmatter should include `enabled: true`. These checks come from the `/hookify` command file of Anthropic's hookify plugin.